Claude Tag accepts work from anyone in a Slack channel that it's in, and the cost of that channel work goes to the organization rather than to the person who asked. This open access is the default; an Owner can restrict use to people in the Claude organization or, on Enterprise, to specific roles. When Claude Tag hasn't arrived in a channel yet, the next step belongs to an Owner in the Claude organization, who runs setup. The product is available on Team and Enterprise plans.